**Is the thinking-block 400 after an advisor change something only certain accounts see? We run Claude Mythos 5.2.**

On Claude Mythos 5.2 it applies to every account, and the same is true of Claude Opus 5.6, Claude Sonnet 5.6 and Claude Fable 5.2. These models enforce the history-editing check everywhere.

For the Claude API advisor tool (beta `advisor-tool-2026-03-01`), three mid-conversation moves count as editing `tools`: pointing it at another `model`, altering its `caching`, and removing it. Each invalidates the thinking blocks already in the history, and the request comes back as a 400.

One exception exists. Under the beta `thinking-binding-controls-2026-08-01`, set `thinking.block_binding.prefix_mismatch_behavior` to `"drop_block"` on the request that makes the edit and on all requests after it.